A product lead is asked whether it is worth an engineer's afternoon to stop pasting large spreadsheets into prompts. He wants real numbers before approving the work.

The Claude Cookbook guide "Cost Optimization on the Claude API" (August 9, 2026) ran the comparison on a 5,000-row CSV claims ledger with one aggregate question, using Opus as its default model. Pasting the ledger into context used 135,201 input tokens and 256 output tokens and cost $0.6824. Uploading it through the Files API and letting Claude query it with the code execution tool, a sandbox where Claude ran pandas, used 19,764 input tokens and 1,790 output tokens and cost $0.1436.

That is 79% cheaper, counting tokens only. The figure excludes sandbox container time, which code execution bills at an hourly rate beyond a free monthly allowance. At that example's scale the charge is negligible.